Browser sign-in on a self-hosted Claude Managed Agents server reuses an existing identity provider application: the one you registered so that developers can log in from a terminal. Tokens presented to the console are compared with a single audience value, whichever is listed first. Put the terminal-login application's audience at the top of `audiences` in the issuer entry so that this check uses it.